**First time deploying this. What decision comes up when I put a Claude Managed Agents worker into my own infrastructure?**

You pick a deployment pattern. In self-hosted sandboxes, a beta feature of Claude Managed Agents, a `self_hosted` environment behaves as a work queue, and the worker is your process that serves it. Two example patterns:

- **Always-on worker:** the process keeps running and claims sessions from the queue.
- **Webhook-triggered workers:** webhooks trigger the workers instead.

Either way, a new session waits in the environment's queue until some worker claims it. When no worker is connected, the session remains queued rather than failing. For a first test, a single always-on worker run with the `ant` CLI is the quickstart setup.